A code comment at `subagents.py:67-70`, with no readable contract behind it, states that a claim record must be the customer's own conversation with the insurer's agent in the support-desk example of Anthropic's single-agent-loop-kit. The as-tool plan of 2026-10-09 asks the scenario's insurer, Harbor Mutual, to confirm this. Because that outside company runs the agent and the agent has to talk with the customer directly across several turns, the plan kept the handoff and only flagged the subagent without editing it. That subagent is `claims`, whose verdict is `keep`.